**Q: I've been treating Claude's cache breakpoints as fully independent buckets, where editing one section leaves all the others cached. Is that how it works?**

Only in one direction. In Claude prompt caching, each `cache_control` breakpoint in a Messages API request ends a cached segment of the prompt prefix. A change at any breakpoint invalidates that segment and everything that follows it. Segments that come earlier remain valid.

Take a request with breakpoints on tools, system instructions, knowledge base documents and conversation, in that order. Editing the instructions leaves the tools segment usable but invalidates the instructions, the documents and the conversation. Editing the tools invalidates all four, because nothing comes before them.